Reviewing a pull request, staff engineer Daniel notices that the new authentication middleware accepts whichever signing algorithm an incoming token announces and always tries the first key it downloaded. The middleware guards an internal service called by Claude Code sessions in a self-hosted environment (public beta on Team and Enterprise plans).

Both shortcuts need fixing for the session token, the JWT in `CLAUDE_CODE_SESSION_ACCESS_TOKEN`. The header's `alg` field names the signature algorithm, and the service must reject the token unless it is ES256, ES384, or ES512. ES256, for example, is ECDSA on the P-256 curve with SHA-256. The header's `kid` field identifies the signing key, so the service verifies against the key with the matching `kid` in Anthropic's JSON Web Key Set.

With `jose` in Node.js, the allowlist is an option to `jwtVerify`:

```typescript
algorithms: ["ES256", "ES384", "ES512"],
```